**Is there a plugin in the Claude marketplace that makes actual live websites, not just mockups?**

Yes, Sitelas is listed there for that purpose. It is a plugin in the Claude marketplace, and its listing opens with the line "Build, edit and publish real websites from the conversation." The work covers three activities: building a site, editing it, and publishing it. All three are driven from the conversation itself. The listing adds that Sitelas hosts the site it creates and publishes it once you approve. Its marketplace page is at https://claude.com/marketplace/plugins/sitelas.